Why might someone attest to a security control in claude.ai and find nowhere to type an answer? The Security posture page omits the comment box, and requests no answer, for organizations that cannot save comments. Using customer-managed encryption keys (CMEK) or zero data retention (ZDR) for Claude Code alongside the responsible setting does not lift the restriction. Certain data-handling settings can cause it, among them those of a HIPAA-ready Enterprise plan.